A customer threatens to churn, a ticket stays unresolved past its service-level agreement (SLA), multiple customers report one problem, or a bug calls for engineering attention that normal support cannot give. Each of these four cases is a stated trigger for the same tool: the customer-escalation skill in Anthropic's customer-support plugin, which packages an escalation for engineering, product, or leadership with full context.